# Design note: permissions that are easier to write, survive and notice

Claude Code uses permissions to allow or deny tool use. Three releases from December 2025 and January 2026 each addressed a different part of that arrangement: writing a rule, handling a refusal, and seeing that a request is waiting.

## Writing a rule for a whole server

An MCP (Model Context Protocol) server supplies tools to Claude Code. Version 2.0.70 (December 15, 2025) added a wildcard syntax for MCP tool permissions:

```text
mcp__server__*
```

One rule in this form covers all tools from one server. It works in both directions, as an allow rule or as a deny rule. Because it takes in every tool from that server, it suits cases where the same decision applies to all of them.

## What a denial does to a subagent

Subagents were run through the Task tool. Version 2.1.0 (January 7, 2026) improved them to continue working after a permission denial, which allowed them to try alternative approaches. A user who refuses a request should therefore expect that the subagent may carry on and attempt the job another way.

## Seeing a pending request in VS Code

Version 2.0.73 (December 19, 2025) added tab icon badges, a change specific to VS Code. A blue badge marked pending permissions, and an orange badge marked unread completions. The color alone separated a tab that needed a permission decision from a tab whose finished work had not yet been read.